To learn whether a local PDF still holds exposed or recoverable sensitive content before it leaves the machine, a user of the Omitly plugin for Claude has the `/check` command. The examination runs on-device, meaning on the user's own computer, so according to the plugin's Claude marketplace listing the PDF stays on that machine.